**Authorization endpoint, login page and permission screen**

The authorization endpoint and the login page must both be under the developer's control before a connector can offer sign-up with Claude (beta). Having a vendor host them is acceptable, provided that control stays with the developer. A third piece is also required: the permission screen, which is the page where a person allows an OAuth client, Claude being one, to access the account they have with the developer.